The "Ask-Once, Then Route Convention" is what the prospect-intake skill in Anthropic's Claude for Financial Advisors plugin follows when tools come back for more than one CRM. Its order is fixed: search one CRM for the prospect, ask the advisor once which CRM is the book of record, then search and write to only that one. The question is asked as soon as the first search returns, whether with a match, several candidates, nothing or an error. The second CRM is never searched before the advisor answers, since a new prospect often isn't in either.